The price list for Claude Opus 4.5, a deprecated model, is quoted per million tokens (MTok):

| Item | Price per MTok |
| :---- | :---- |
| Input | $5 |
| Output | $25 |
| 5-minute cache write | $6.25 |
| 1-hour cache write | $10 |
| Cache read | $0.50 |

The last three rows apply to prompt caching. Requests sent through the Batch API receive a 50% discount, which covers input and output alike.